**I opened the iOS Simulator pane in Claude Code Desktop and there's no phone in it. Do I need to boot one in Xcode first?**

No, you can do it from the pane. When the iOS Simulator pane (public beta, macOS) isn't showing a device yet, click **Attach simulator**. To choose a specific simulated iPhone or iPad, click the arrow next to that button and pick one. Picking a device that's shut down boots it for you. If Xcode or its simulators are missing from your Mac, the pane displays setup steps instead, and it checks each one off as you complete it.